**Q: Asset Balances - Archives in TRES Finance: does Claude compare snapshots over time, or just read the latest?**

A: It compares them. For the Asset Balances - Archives report (`ARCHIVED_BALANCES`), the playbook in the TRES Finance plugin's `tres-report-analyzer` skill tells Claude to take total fiat value at the snapshot date and top holdings from the summary tabs. In the `raw_data` tab, Claude reports the date range of the snapshots present, compares the earliest and latest snapshot to show which assets grew most and which declined, and notes assets that appeared or disappeared between snapshots. It also compares Historical with Running balances and counts the discrepancies.